Is it too late to go back to the new release once the backup has been loaded? In a Docker Compose restore of self-hosted Claude Managed Agents, it isn't, provided that the databases haven't been swapped yet. The load goes into a second database and leaves the current one in place. Stop what is running with `docker compose down` from the old Compose directory, move to the new Compose directory, and start that release with `docker compose up --build -d`.